The Zoho Show plugin for Claude lists 24 tools on its Claude marketplace page. One is named `createPresentation`. The other 23 share the prefix `createSdkPresentation`, and the word that follows the prefix sorts them into three groups: Anchoring (5 tools), Data (3 tools) and Slide (15 tools). One name from each group shows the pattern:

```
createSdkPresentationAnchoringAlign
createSdkPresentationDataUpdate
createSdkPresentationSlidePicture
```